A tool call can still be waiting on the client when a turn dies in a Claude Managed Agents session (beta, Claude API). The dead turn is reported by a `session.error` event with a `retry_status` of type `exhausted`, after which the session normally returns to idle and the client may send a new prompt. In the case of that pending tool call, the session can also go idle with `requires_action`.